**Q: Can't find where the OAuth app's secret goes for a vault credential. Go SDK, Managed Agents.**

Look under `Refresh.TokenEndpointAuth`, which describes how to authenticate to the OAuth token endpoint. In Claude Managed Agents (beta), that field is an `anthropic.BetaManagedAgentsMCPOAuthRefreshParamsTokenEndpointAuthUnion`. Set its `OfClientSecretPost` variant to a pointer to `anthropic.BetaManagedAgentsTokenEndpointAuthPostParam`, and put the secret in `ClientSecret` as a plain string:

```go
refresh := anthropic.BetaManagedAgentsMCPOAuthRefreshParams{
    TokenEndpoint: "https://slack.com/api/oauth.v2.access",
    ClientID:      "1234567890.0987654321",
    RefreshToken:  "xoxe-1-...",
    Scope:         anthropic.String("channels:read chat:write"),
    TokenEndpointAuth: anthropic.BetaManagedAgentsMCPOAuthRefreshParamsTokenEndpointAuthUnion{
        OfClientSecretPost: &anthropic.BetaManagedAgentsTokenEndpointAuthPostParam{
            ClientSecret: "abc123...",
        },
    },
}
```

The full path from the new credential's params is `Auth`, then `OfMCPOAuth`, `Refresh`, `TokenEndpointAuth`, `OfClientSecretPost` and finally `ClientSecret`.